Reading what was said in a Claude Enterprise chat takes a second request, because the Compliance API's List chats response (`GET /v1/compliance/apps/chats`) holds only metadata such as `id`, `name`, `model`, and `user`. With a chat's `id`, this call returns content, attached files, and inline artifacts (structured documents produced by Claude within the chat):

```bash
curl --fail-with-body -sS \
  "https://api.anthropic.com/v1/compliance/apps/chats/claude_chat_01H5CWunD7RpVJ5bHa8RCkja/messages" \
  -H "x-api-key: $ANTHROPIC_COMPLIANCE_ACCESS_KEY" \
  -H "anthropic-version: 2026-10-21"
```

The endpoint shown is Get chat messages, called for each chat ID.